Claude Console organization deletion cannot be reversed once seven days have passed. For that reason, any necessary data should be backed up before a Console Admin deletes the organization. The backup is part of the preparation for deletion, alongside confirming the correct organization and notifying the users who belong to it.